Diego has installed a feature-building plugin that a teammate recommended, and now he is staring at a prompt, unsure what to type. He needs to add sign-in to his app.

With Feature Dev, the plugin from the Claude marketplace, he runs the `/feature-dev` command followed by a description of what he wants to build. The listing gives an example close to his own task:

```
/feature-dev Add user authentication with OAuth
```

If he has not yet worked out how to phrase the request, he can run the command with nothing after it, and the guided workflow starts anyway:

```
/feature-dev
```

Either way, the plugin walks him through discovery, codebase exploration, clarifying questions, architecture design, implementation, quality review, and a final summary.